Even when Claude runs a process from end to end at an investment firm, a person stays involved. That person checks the exceptions along with a sample of the remaining work, and nothing is acted on until the person has approved the results. This is the end state that Anthropic describes in its guide "The AI Investment Firm", where it forms the highest level of the AI maturity curve, named "Core business processes".